Grace maintains a help desk tool and has a spreadsheet of tickets that colleagues already labeled. Her workaround is to paste the same handful of samples into every request to Claude, although they often have little to do with the ticket at hand.

Retrieval-augmented generation (RAG) chooses the samples per ticket. In the Claude Cookbook guide "Classification with Claude" (May 19, 2024), RAG for classification starts by storing embeddings, vector representations of the labeled training data, in a vector database. When a query arrives, a similarity search finds the most relevant examples for it. Those examples go into the prompt next to the query and the class definitions, giving Claude additional context and improving the accuracy of its classifications. Grace's spreadsheet can serve as the training data, much as 68 labeled insurance tickets do in the guide.